**First day with Claude Managed Agents. I've got an environment set up in PHP. Can I jump straight to `sessions->create`, or does something else come before it?**

An agent has to come first. A Managed Agents session needs an agent that already exists, so in the Anthropic PHP SDK `$client->beta->agents->create()` is the required step ahead of any session. The agent is the stored object that defines the model, system prompt and tools, and the session refers to it by ID.

```php
$agent = $client->beta->agents->create(
    name: 'Coding Assistant',
    model: 'claude-opus-5-6',
    system: 'You are a helpful coding assistant.',
);

$session = $client->beta->sessions->create(
    agent: $agent->id,
    environmentID: $environment->id,
);
```

Both calls are in the `beta` namespace. Because agents persist, run the first call once during setup and reuse the ID for later sessions.